**Why a non-`2xx` reply fails a first MCP webhook subscribe**

If a callback endpoint returns a non-`2xx` status to the first signed challenge it receives, the client's `events/subscribe` request fails. SEP-3415, the MCP Events extension created 2026-10-05, has the server send that verification challenge (a nonce the endpoint must echo) while the subscribe call is still open, so the endpoint's answer decides the call's outcome. A receiver cannot lean on the rules about retryable statuses that apply to regular event deliveries, since they are excluded for this handshake. The failure reaches the client as `CallbackEndpointError`.